`anthropic.AnthropicBetaServerSideFallback2026_07_01` is the beta that accompanies `Fallbacks` on `client.Beta.Messages.New` in the Claude Go SDK. Together they enable server-side refusal fallbacks for Claude Fable 5.2, so that a policy decline is re-served by the listed model in the same call. Support is documented only for the Claude API and Claude Models on Google Cloud (Anthropic managed).

```go
resp, err := client.Beta.Messages.New(ctx, anthropic.BetaMessageNewParams{
    Model:     "claude-fable-5-2",
    MaxTokens: 16000,
    Betas:     []anthropic.AnthropicBeta{anthropic.AnthropicBetaServerSideFallback2026_07_01},
    Fallbacks: anthropic.BetaFallbacksParamUnion{
        OfBetaFallbackArray: []anthropic.BetaFallbackParam{{Model: anthropic.ModelClaudeOpus4_8}},
    },
    Messages: []anthropic.BetaMessageParam{ /* ... */ },
})
```